Two forms of a Messages API request keep Claude Opus 5.6 from rejecting its thinking configuration: send no thinking field at all, or send one whose type is `"adaptive"`. Both turn out the same way, since adaptive thinking never switches off on `claude-opus-5-6`. Other values risk a 400 error. The field in question is `thinking`, spelled `Thinking` in C# and Go. This Python call omits it and still runs with adaptive thinking:

```python
client.messages.create(
    model="claude-opus-5-6",
    max_tokens=4096,
    messages=[{"role": "user", "content": "..."}],
)
```